When Anthropic stops trying to start a runner for a cloud session in a Claude Code self-hosted environment (public beta, Team and Enterprise plans), the event is recorded under a cause of `hook_declined`, `retries_exhausted` or `lease_expiry`. The autoscaling orchestrator exposes the tally from Claude Code v2.1.328 onward as `claude_code_self_hosted_orchestrator_sessions_given_up_total`, labeled by `cause`. With several orchestrator instances, add their values together using `SUM`:

```
sum by (cause) (claude_code_self_hosted_orchestrator_sessions_given_up_total)
```